Some runners who email a trail-race organizer belong to a club, and many do not. The registration site, written in PHP 8, stores the placeholder "n/a" for those entries and strips it out before printing the start list.

Structured outputs in the Claude PHP SDK constrain Claude's JSON to a schema inferred from a class's property types, and nullability decides what is mandatory. A property declared with `?type` is an optional field. Every non-nullable property is a required field.

```php
use Anthropic\Lib\Concerns\StructuredOutputModelTrait;
use Anthropic\Lib\Contracts\StructuredOutputModel;

class Entry implements StructuredOutputModel
{
    use StructuredOutputModelTrait;

    public string $runnerName;
    public int $distanceKm;
    public ?string $club;
}
```

`runnerName` and `distanceKm` are required here, and `club` is optional, so the placeholder can go. Dropping the question mark from `?string` would make `club` required again.